**The served-model assertion**

A served-model assertion is an eval harness check that the model which answered is the model that was requested. It reads `model` from the Claude API response, first on a smoke case (one quick trial request), and then asserts it on every call. One difference is allowed: documented alias-to-snapshot resolution, where an alias in the request comes back as its snapshot. Any other mismatch, for instance from a provider fallback or a capacity reroute, should fail the attempt loudly.